**Decision guide: which latency change to try first in a Claude application**

A task built on the Claude API can be shortened in five ways. Match the approach to where the time goes.

- **Many model calls per task:** aim for fewer calls.
- **Each response is slow to begin:** aim for a shorter time to first token (TTFT), the delay between sending a request and the first token of any kind, thinking included. Part of TTFT is a model-dependent floor and part is reading uncached prompt content, so check how much of the prompt is uncached.
- **Responses are long:** aim for fewer output tokens. Hidden thinking counts here as much as displayed thinking.
- **Tokens arrive slowly:** aim for faster output.
- **The model sits idle:** aim for less time outside the model.

Before settling on a candidate, ask who controls the lever, meaning the setting or design choice that affects latency. The set of available levers differs by platform. A project running on a framework such as the Agent SDK or Managed Agents also hands many levers to that framework, so list the ones the application's code really sets.

Next, rank the remaining candidates using the approximation that task time equals calls multiplied by TTFT, plus output tokens divided by output speed, plus everything else. Because this is a first-order model, it gives an order of trial and nothing more. A smaller model may finish later, and a prefetch may delay the first token; only measurement reveals either.

Finally, confirm that answer quality can be checked after the change. If the project has no eval, `/claude-api build-eval` builds one.